Cloudflare offers a CASB (cloud access security broker) integration with the Claude Compliance API, the Anthropic interface that lets security platforms monitor Claude activity. It gives security teams agentless visibility into posture, data, and compliance risks across their organization's use of Claude. The Compliance API is available to Claude Enterprise plans and Claude Platform customers, and Cloudflare provides a setup guide for the integration.